**Images referenced by file ID or by URL in a deployment's initial message**

An image in the initial user message of a Claude Managed Agents deployment can point to a file that was uploaded earlier, or to an address from which the image is fetched. In the first case the identifier is the String `file_id`, inside the image source's `file` block. In the second the address is the String `url`, inside a block that is also called `url`. The `anthropic_beta_deployments` data source of Anthropic's beta Terraform provider returns both as read-only values:

```
items.initial_events.user_message.content.image.source.file.file_id
items.initial_events.user_message.content.image.source.url.url
```